**Readiness checklist: evals and owners before the bottleneck search**

Step 1 of Anthropic's "The path to an AI-native SDLC: where and how to start" (December 17, 2026) asks teams to agree on overall targets before Step 2, where they look for a bottleneck in the software development lifecycle (SDLC). Two parts of Step 1 are a small eval set, meaning test cases that define correct results for the team, and a set of named owners.

**Eval set**
- The team has drawn cases from incidents, reverts and fix-forwards.
- It has added bugs that review missed and review comments that found real problems.
- The first set is a small sample, and the effort stays short.
- Claude's work is tested against the team's own code and reviewers.

For comparison, the authors say that Anthropic assembled its reviewer's eval set from past pull requests that had caused incidents, with their reverts and fix-forwards, and that each bug was confirmed by engineers who knew the code.

**Owners that most organizations need**
- An executive sponsor for engineering, security and assurance is in place. As the directly responsible individual (DRI) for priorities, the sponsor agrees to one approach for all teams.
- A product owner holds the specs and the intent, the statement of what to build.
- A tech lead writes the review policy.
- A security lead is involved from the start.
- A platform engineer and a release or change manager build and run the approval gates.